**Prerequisites before attaching a dollar cap to an agent session**

Before adding a hard spend ceiling to a Claude Managed Agents session, confirm the platform and the header. The platform can be the Claude API, Claude Platform on AWS, or Claude Models on Google Cloud (Anthropic managed); on each one the feature is in beta for all models. These ceilings are called session budgets, and requests that use them need to send the beta header `managed-agents-2026-04-01`.